In the admin panel of a newsletter-drafting product, a dropdown lists Claude models, and each one carries a single flag: available or retired. The product's customers connect through different platforms, and the developer is unsure which value to give Claude Sonnet 4.5.

One flag is not enough, because the status depends on who operates the platform. Claude Sonnet 4.5 is retired on Anthropic-operated platforms. Partner-operated platforms set their own retirement schedules, so the Anthropic status does not settle whether a given partner still serves the model. The panel should record availability per platform, hide Claude Sonnet 4.5 for Anthropic-operated connections, and follow each partner's schedule for the rest.

Anthropic's Model deprecations page gives the retirement date and the recommended replacement. Note that Claude Haiku 4.5 is the only other model with context awareness, the automatic tracking of remaining context window space.